**Which setting replaces my tiny thinking budget on Claude Haiku 5.5?**

*We route support tickets, mostly easy ones. On Haiku 4.5 we kept the budget small on some routes and thinking off on others, purely to save tokens.*

Effort takes over that job. On Claude Haiku 5.5, `output_config.effort` controls how much the model thinks. Leave the `thinking` field out, or send it explicitly:

```json
"thinking": { "type": "adaptive" }
```

For routes where Claude Haiku 4.5 ran with no thinking or a small budget to save tokens, pick a lower effort level. Claude Haiku 5.5 thinks less at lower levels and can skip thinking entirely on simpler requests, which suits easy tickets. Don't carry the old budget over, because `{"type": "enabled", "budget_tokens": N}` returns a 400 error on this model.